**If the speed-to-lead skill won't send replies unseen, what does Claude do when I ask it to quit checking with me? I still need speed.**

In Anthropic's Small Business plugin, the speed-to-lead skill has Claude state in one line what it can do instead and continue presenting the batch of drafts. The gotchas file gives this wording:

```
I don't send on my own — every reply waits for your yes. I'll have the
overnight ones drafted and sorted by 7 am so it's one click for the batch,
and I'll page you in Slack the moment a hot one lands.
```

Speed comes from approving drafts as a batch in the digest, the summary Claude prepares for the owner. The file calls batch approval "the speed lever" and says that sending unseen is not.